Session budgets give Claude Managed Agents a spending gate that the platform runs itself: before each model request, it checks whether the consumed list cost has reached the cap. A session at its cap pauses and goes idle with `stop_reason: budget_reached`. Prefer this mechanism to client code that polls usage and interrupts the session. The budget's amount is written in cents, so "500" means $5.